**`sub` and `tenant` claims in Claude Tag identity tokens**

The `sub` claim of every Claude Tag identity token names one agent in one organization, an agent being Claude's identity in one Slack channel. It begins with the Subject prefix:

```
wimse://identity.anthropic.com/org/<your organization ID>/agent/
```

The `tenant` claim, also present in every token, carries your organization ID. That is the same value that appears between `/org/` and `/agent/` in the prefix.